**Q: Logged out of Claude Desktop to move my MDM-managed device to the Enterprise Admin Console. There's no "Or sign in with Claude.ai" option. Fix?**

An admin needs to remove two keys from the device's current configuration:

- `deploymentMode`: remove it from the managed profile.
- `disableDeploymentModeChooser`: remove it from the managed profile and also from your bootstrap server's response.

The managed profile is the macOS configuration profile, the Windows registry policy, or the Linux `/etc/claude-desktop/managed-settings.json` file. With the keys removed, choose **Log out** from the account menu, then **Or sign in with Claude.ai**, and sign in to your organization. Check the app version as well, because moving a device with a managed profile requires Claude Desktop 2.37337.0 or later.